Redaction is part of how `--debug` works in `ant`, the Claude API's command-line tool. The flag prints the HTTP request and response to stderr, and the CLI removes API keys from that printout. Because `ant` sends the API key in the `Authorization` header, that header still appears in the trace, with a placeholder where the key would be:

```text
Authorization: Bearer <REDACTED>
```